**Can I forecast next quarter's spend by applying the new per-token price cut directly to our current bill?**

Not reliably, because a price cut doesn't pass one-for-one to a workload's cost. Between Claude Haiku 4.5 and Claude Haiku 5.5, token prices fell by up to 90%. On Anthropic's 79 scripted Claude Managed Agents tasks, run October 7, 2026, token cost fell about 75%. The shortfall came from long prompts: about 5% of Claude Haiku 5.5's requests exceeded 100,000 tokens, paid higher long context prices, and carried 73% of its cost. Both totals are at list prices with 5-minute prompt caching, priced request by request, and they leave out session runtime.